**After a deploy, all our Claude Compliance API calls answer 404 with just two words, `Not found`. Did we lose everything?**

That message doesn't report deleted content. A 404 whose entire message is `Not found` means the request did not authenticate or the path does not exist, and any endpoint can return it, list endpoints included. Since everything broke together, check that the deploy still sends a key in the `x-api-key` header and that it starts with `sk-ant-api01-` (Compliance Access Key) or `sk-ant-admin01-` (Console Admin API key). If only one path fails, check that path instead. The Security posture endpoint is an exception: a bare `Not found` there has other causes and doesn't indicate an authentication failure.